A comparison site for AI models stores one safety link per model, and its database rejects duplicate addresses. The row for Claude Mythos 5.1 stays empty, because the only address the developer can find is already attached to Claude Fable 5.1.

That address is correct for both rows. Anthropic reports the safety evaluations for Claude Mythos 5.1 in the same system card as those for Claude Fable 5.1, at https://www.anthropic.com/claude-fable-5-1-mythos-5-1-system-card. A system card is the document holding safety evaluations and deployment decisions, and this one covers the two models jointly.

The fix is to let two rows share the link. The Mythos row also deserves an access note. Claude Mythos 5.1 offers the same capabilities, specifications and pricing as Claude Fable 5.1, but only to organizations verified through Anthropic's verification programs, such as the Cyber Verification Program.